`isSupportVirtualBackground()`, `setVirtualBackground()` and `removeVirtualBackground()` are the virtual background methods of the Zoom Meeting SDK Web Component View client. The first checks support, the second sets a background from an `imageUrl` argument, and the third removes the background. Each is awaited in the examples of the partner-built Zoom plugin in anthropics/knowledge-work-plugins.

```javascript
const isSupported = await client.isSupportVirtualBackground();
await client.setVirtualBackground(imageUrl);
await client.removeVirtualBackground();
```